# Troubleshooting: RESUME-LINK-BROKEN after a review that finished

**Applies to:** the Claude Cookbook's scheduled repository reviewer, built on the Claude Agent SDK in Python, where a follow-up review resumes the session of an earlier one.

**Symptom.** The notebook prints `RESUME-LINK-BROKEN` and then prints `REVIEW-CYCLE-COMPLETE` anyway.

**Meaning.** The pairing is by design. The marker reports a failed continuity check on a run that completed. It fires under this condition:

```python
if second.session_id != first.session_id or not echoed or (prior_ids and not matched):
```

Here `first` and `second` are the two runs' outcomes, `echoed` says whether the follow-up named the first review's id, `prior_ids` are run 1's finding ids, and `matched` are the ones recalled. Differing session ids, a missing echo, or zero recalled ids when run 1 had findings will each trigger it.

**Harmless cause: a repeated follow-up in the notebook.** The notebook's baseline stays pinned to run 1. Running the follow-up again reports `prior_review_id_echoed=False` and prints the marker although the resume worked. The companion script `scheduled_review.py` stores a fresh baseline after every run, so its link survives repeated follow-ups.

**Related symptom: the script reviewed cold.** Look for `.last_review_session` in the script's service directory. The script resumes when that file is present and starts a cold review when it is absent. Its `read_state` function supplies the persistence that variables gave the notebook.

**Not a fault: different-looking findings.** Output varies between runs. The reviewer may reword findings, pick other ids, split one bug into several findings, or add lower-severity observations. The ids listed in `resolved` track what the change fixed, however the bug was split. Judge continuity by the fields of the `RESUME-LINK` line.